The bottom pull request in Amara's chain has merged, so she points the next one at the default branch. Its approval check now sits waiting, although the change was reviewed earlier against the old base.

This is how the pull request review crew (`pr-review-crew` in anthropics/claude-quickstarts) treats a retarget. The check waits until the crew has reviewed the pull request whole and counted how many people must approve for the new base. That count never drops below an earlier one, so if two approvals were asked for before, Amara still needs at least two.

The crew also opens stacked pull requests of its own to offer fixes, from branches named `review-crew/pr-N`. It skips reviewing those unless they go into the default branch.